**Worked example: the explain-before-hints policy in Pensive**

Pensive is an AI Teaching Assistant (AI TA) for higher education, built largely on Claude. This example follows one of its instructor-controlled AI policy settings through a course.

*Setup.* An instructor brings in Pensive as the course's official AI TA. Students then have access to interactive solving of past exams and assignments with an AI tutor available 24/7, lecture note support that answers with citations from course materials, and real-time assistance during classroom discussion sections.

*The setting.* The instructor turns on a policy that co-founder Yoonseok Yang described this way: "Instructors can require students to explain their thought process before getting hints."

*The student's move.* A student stuck on a problem presses the hint button, then presses it again, without writing anything about an approach.

*The response.* According to Yang, "If students press the hint button repeatedly without explaining their approach, Claude insists they show their work first." This behavior applies when the policy is enabled. Yang's account names no particular model version; the versions that Pensive's Claude case study names, for accuracy gains, are Claude 3.5 Sonnet and Claude 3.7 Sonnet.

*Why the model matters here.* A policy of showing work before receiving help depends on the model following instructions. Yang said that Claude models follow instructions better than other models, and the case study describes that capability as essential to maintaining academic integrity.

*Why Pensive built it.* The company wants its AI TA to support human TAs and advance critical thinking. Yang's stated aim was a product "endorsed by institutions and loved by educators rather than being viewed as a cheating tool," an approach that led to partnerships with instructors at Columbia University, Harvey Mudd and UC Berkeley.